Human feedback is named in the title of one notebook in the Building Effective Agents Cookbook, part of the GitHub repository `anthropics/claude-cookbooks`. To open it, go to `patterns/agents` and follow the path `self_improving_harness/self_improving_harness.ipynb`, which places the file in a subdirectory. The README links this Jupyter notebook as "Build a Self-Improving Harness from Human Feedback".